A travel-booking assistant has been running on Claude Opus 5.6, and its developer is about to adjust how prompts and replies get recorded. The worry is that touching this configuration will undo earlier setup and bring back 403 errors. The assistant uses Claude Models on Google Cloud (Google managed).

Two separate settings are involved. Request-response logging is Agent Platform's service for logging prompts and completions. Data sharing gives Anthropic access to prompts to Claude Opus 5.6 and its responses, and the model returns 403 without it unless the project is approved for zero data retention. Both are changed through `setPublisherModelConfig`.

To keep data sharing on while changing logging, set `updateMask` to `loggingConfig` in the `setPublisherModelConfig` request. The reverse case works similarly: when turning on data sharing, `updateMask` is set to `dataSharingEnabledProvider` so that the request doesn't replace the logging settings.